**Watching usage and cost on a Managed Agents stream**

A developer who wants to follow how much a Managed Agents session (Claude API, beta) has consumed can read it from the session's event stream. From time to time the stream delivers a snapshot with the session's accumulated usage along with its tracked list cost. The usage figure is a running total, not an increment. This periodic snapshot is the session usage event, `BetaManagedAgentsSessionUsageEvent`.